After a sign-off with a comment was rejected, an engineer at a karaoke app company filed a request for higher permissions, reasoning that reviewers must face stricter checks than the people who run the organization.

More permissions would change nothing here. The claude.ai Security posture page can refuse to save an attestation, its term for such a sign-off, because of the attestation's comment. Role does not affect these refusals, so they apply to an Owner just as they apply to a member with **Can manage** in a custom role's **Security posture** row.

Role matters at an earlier point: it determines whether a member can attest at all. An Owner, a Primary owner, a custom role with **Owner access**, and **Can manage** allow it, while **Can view** does not. When a save is refused because of its comment, the comment is the thing to revisit.